**From incident history to triage playbooks**

A team that wants a read-only Claude diagnosing, escalating and learning in its incident channel can start from its own past incidents, which are converted into triage playbooks. About ten minutes is enough to see the process run on a fictional team's history. The tool is the generalized on-call setup kit that Anthropic's Continuous Integration team created on GitHub. According to engineer Sachin Malhotra's August 2026 article, the team's own Claude Tag setup was a matter of hours rather than days.